`~~scientific illustration` and `~~AI research` are two connector placeholders in the Bio-Research plugin of Anthropic's anthropics/knowledge-work-plugins GitHub repository, each standing for the tool a user connects in that category. BioRender is the MCP server included under Scientific illustration, and Owkin is the one included under AI research. Neither category has any other options listed.